**Q: I'm new to all this and not technical at all. If I hook up the Grasshopper Bank connector to Claude, I'd have to learn some query syntax to get anything out of it, wouldn't I?**

No query syntax is needed, because the Grasshopper Bank connector works through natural language. The connector is an MCP server that connects Claude to a Grasshopper Bank customer's banking data, and its Claude marketplace listing names four things you can do by asking in ordinary words: query balances, analyze spending patterns, retrieve transaction history and surface financial trends. You might ask Claude what your balances are, or ask it to look at patterns in your spending.